Two colleagues at an architecture firm compared notes over lunch. Ji-ho had attached a long project brief, named the audience, and watched Claude begin making slides immediately. Renée had typed one sentence about a client pitch and got questions back instead. She wondered whether something had gone wrong.

Nothing had. In Claude Slides, the feature that builds decks in a conversation with Claude, the first response depends on how much the request contains. With a lot of information, Claude may get straight to work. With a shorter request, it may ask a few questions first or share a short outline for you to respond to.

Renée can answer the questions or react to the outline. Next time, she could state the purpose and audience and attach her files up front, since more context also makes a better deck.